For a startup log line, the maintainer of a theater box-office tool wants his Python service to print which Anthropic-built file abilities it can draw on. Right now the list is a comment that he typed from memory.

The Skills API in the Claude API lists Agent Skills directly. Passing `source="anthropic"` asks for the Anthropic-managed ones. In the Python SDK, with imports and `client` set up at the top of the script:

```python
skills = client.skills.list(source="anthropic")

for skill in skills.data:
    print(f"{skill.id}: {skill.display_name}")
```

The Skills are in the result's `data` field, and the loop prints each one's `id` followed by its `display_name`. Four appear: `pptx`, `xlsx`, `docx` and `pdf`, for PowerPoint, Excel, Word and PDF. An identifier such as `pptx` is what goes in `skill_id` when a Messages API request enables that Skill.